**Edit connection dialog for the Claude Tag Snowflake connector**

The **Edit connection** dialog is where an admin changes the host of a saved Claude Tag Snowflake connector. To open it, go to **Organization settings > Claude Tag > Claude's connectors**, click **Snowflake**, open the menu on the credential's row in the **Access from** table, and click **Edit**. In this dialog the **Allowed websites** setting is labeled **Allowed hosts**. Change the host there and click **Save**.